During a permissions cleanup, a project owner deletes Anthropic's read-only access to a Google Cloud project's basic details and IAM policy. The project is still linked in Anthropic's Verification Portal afterward, but refreshing it no longer works. What the owner deleted was verification access, the setup granted while linking. An AWS account behaves the same way: the link survives the removal, and a refresh has to wait until the access is granted once more.